Farmers in a growers' cooperative get frost and spraying advice by text message. Replies from Claude Fable 5.2 keep running to several paragraphs, so the developer lowers the effort level from `high` to `low`, expecting shorter texts. The messages arrive sooner but are about as long as before.

The developer reached for the wrong control. On Claude Fable 5.2, effort sets how much the model thinks, how many tool calls it makes, how long a turn takes and how many tokens it uses. It has little effect on the length of the assistant's responses.

Length and tone are changed through prompting. A line such as "Reply in two short, plain sentences suitable for a text message" addresses both. If it goes in the system prompt, it should apply to new conversations only, because changing `system` on a resumed conversation can return a 400 error.